**Set Up Slack Channel and its two alternatives**

Set Up Slack Channel is the Claude Tag API request that creates Claude Tag's settings record for a Slack channel, and it needs two identifiers issued by Slack: the workspace ID and the channel ID. It is one of three routes. A person can instead set the channel up in claude.ai, or Claude's first use in the channel can do it, usually at the moment someone adds Claude to that channel in Slack. The API is a beta for Claude Enterprise organizations only.